**Should I key my plugin report on group name or group ID?**

*I grouped plugin usage by RBAC group and a few names came back null.*

Key on the ID. When a request to the Claude API's beta `GET /v1/organizations/analytics/plugins` endpoint includes `group_by[]=rbac_group_id`, each row gains `rbac_group_id`, a tagged RBAC group identifier of the form `rbac_group_...` spelled the same way as in the spend-limits API. Without that grouping, the field is absent.

Alongside it comes `rbac_group_name`, the display name, when name resolution is available. The name is null if the group has been deleted or its name couldn't be resolved, while `rbac_group_id` stays stable. Users count toward every group they held during each covered UTC day, so grouped rows can sum above organization totals.